Combining a referenced definition with a second schema, as below, gets a 400 error from Claude structured outputs:

```json
{
  "allOf": [
    { "$ref": "#/$defs/label" },
    { "type": "string" }
  ]
}
```

The cause is a limit on `allOf`: once it lists at least two schemas, none of them may directly contain `$ref`, `anyOf`, or another `allOf`. Conflicting schemas, such as ones with different `type` values, are rejected with a 400 too. Outside these uses the keyword is supported, though certain schema rules are different on Claude 5.5 and earlier models.